The `access_denied` value reaches a Sign in with Claude app (beta) in testing when someone outside its **Test users** list attempts sign-in and then comes back to the app. Before that, the person is shown a message that the app is in testing. To let them in, add their Claude account email address to the list, which holds up to 10 people, or publish the app so that any Claude user can sign in once it's approved.